**Decision guide: can the Enterprise Admin Console set this Claude Desktop key?**

An organization can manage Claude Desktop on third-party (3P) deployments from the Enterprise Admin Console, which stores the settings in a hosted configuration that apps download. Work through these questions for each key.

**Does the key have the Admin Console badge in the Works with column?** If it has no badge and its entry says "Not available", the hosted configuration cannot hold it and the console cannot set it. With a badge, the key takes effect under console management.

**Does the badge show "Set automatically" on hover?** Leave the key alone. Anthropic fills it in from the organization's own settings, such as its name or its built-in browser settings, on each configuration download. Writing a value for it in the hosted configuration changes nothing.

**Does the badge have no hover text?** The hosted configuration can hold the key. Use the console page that has a field for it. When no page has one, import a configuration file or use the Admin API.

**Is the particular value accepted?** Holding a key does not mean accepting every value. The hosted configuration refuses, for example, an API key or token placed in a request header, and it refuses the Claude API as the inference provider.

**Is the key unavailable but still needed?** Check whether it is among the few keys that the app reads from an MDM profile on a console-managed device that also has one. The network proxy keys are an example: the console can't set them, but the profile can. The Enterprise Admin Console guide lists the full set.